An architectural decision changes, or a new pattern appears in the codebase: in both cases Anthropic advises updating the project's CLAUDE.md file and including that edit in the pull request next to the code changes. CLAUDE.md is the file that documents conventions, environment setup and project-specific behaviors for Claude Code. Anthropic's guide to scaling agentic coding across an engineering organization sums up the practice as "Treat like documentation."